Later advisor calls can read the stable prefix of the advisor's prompt from cache when earlier calls in the conversation have written it there. In the Claude API's beta advisor tool, which lets an executor model consult a more capable advisor model, a cache entry is written on each advisor call, at a TTL (cache lifetime) of `"5m"` or `"1h"`. None of this happens unless the tool definition includes `caching`:

```json
{"type": "advisor_20260301", "name": "advisor", "model": "claude-opus-4-8", "caching": {"type": "ephemeral", "ttl": "5m"}}
```